The **Paste an API key** route of the Claude Tag Amplitude connector lets Claude run analytics queries, such as event segmentation, funnels, and retention, through Amplitude's Dashboard REST API. It works whether Amplitude hosts the organization's data in its US data center or its EU data center. Pair this route with a plugin that covers Amplitude so that Claude knows how to call the REST API. Admins add that plugin on the **Skills and plugins** tab of the Claude Tag admin settings.